Ten minutes into a support escalation, an engineer at an events agency still cannot say whether the registration app has a bug or whether Zoom is misbehaving. The client wants to know whose problem it is.

The last two steps of the troubleshooting checklist in the partner-built Zoom plugin, kept in the GitHub repository anthropics/knowledge-work-plugins, address that question. Step six is to test the failing Zoom REST API call with Postman. Its stated purpose is to isolate a code issue from an API issue, since the request is then sent without the app's own code. Step seven is to check Zoom's status by visiting status.zoom.us. The plugin's reference also points to that page for a `503 Service Unavailable` response, which it describes as the Zoom service being down. These steps come after five earlier checks covering the HTTP status, message, Zoom error code, authentication and rate limits.